Anry is a plugin listed in the Claude marketplace and made by Flowganise Pty Ltd. It connects Claude to a user's website and to that user's ads. According to its listing, Claude can then say where customers are being lost, what each of those losses costs and what to change. The listing calls each point of customer loss a "leak" and says the answers come "from what actually happened."